**`bash_code_execution_output` and its two parent types**

`bash_code_execution_output` is the block that carries a `file_id` for a file created by an Agent Skill in a Claude Messages API response. It is nested two levels down. The outer item in `response.content` has type `bash_code_execution_tool_result`, its `content` has type `bash_code_execution_result`, and that object's own `content` holds the output blocks. With the Anthropic Python SDK, where `response` comes from `client.messages.create`:

```python
file_ids = []
for item in response.content:
    if item.type == "bash_code_execution_tool_result":
        if item.content.type == "bash_code_execution_result":
            for file in item.content.content:
                file_ids.append(file.file_id)
```